**Troubleshooting: "Output blocked by content filtering policy"**

*Symptom.* An Anthropic commercial customer receives an error with the message "Output blocked by content filtering policy".

*Where the explanation is.* Anthropic explains why this error occurs in the Anthropic Privacy Center at privacy.claude.com. The relevant collection is "Commercial Customers", which serves people using the API, the Console, and the Team and Enterprise plans. The article's title quotes the error text, so it is easy to recognize: "Why am I receiving an 'Output blocked by content filtering policy' error?"

*Other questions in the same collection.* Several separate topics have their own articles, and choosing the right one depends on what is actually being asked.

- A person who believes that a user is infringing their copyright needs the reporting article, "I think a user is infringing my copyright. How do I report it?"
- A site owner who wants to know whether Anthropic collects data from websites, and how to stop its crawler, needs "Does Anthropic crawl data from the web, and how can site owners block the crawler?"
- Someone asking how usage is studied needs the article on Clio, which analyzes usage patterns while protecting user data. That article is "How does Clio analyze usage patterns while protecting user data?"

The content filtering article is about an error message that a customer has received. The copyright article is about making a report, the crawler article is about blocking a crawler from a website, and the Clio article is about usage analysis.